**I've been checking each speed lever's price against our per-task cost cap one by one, and rejecting anything a touch over. Right approach for a Claude API search on an eval?**

Two corrections. Rule 3 of a measured latency search applies the cost limit per task to whole configurations, so what you compare with the limit is the cost per task of the complete configuration. The comparison also allows for noise: a cost per task that falls within the noise of the limit counts as within it, so a result a touch over may still qualify. The condition "no more than today's cost", which defines one of the two results the search chooses, is read with that same allowance.